**So here's a weird one. My Claude Managed Agents session goes idle, I list its files right away in Python, and I get nothing. I run it again by hand and the files are there. Am I doing something wrong?**

Most likely you are seeing indexing lag. About 1-3 seconds can pass between the `session.status_idle` event and output files appearing in the beta `files.list` call. Retry once or twice when the list is empty:

```python
import time

for attempt in range(3):
    files = client.beta.files.list(
        scope_id=session.id,
        betas=["managed-agents-2026-04-01"],
    )
    if any(f.downloadable for f in files.data) or attempt == 2:
        break
    time.sleep(2)
```

This loop makes one attempt and up to two retries. It tests `downloadable` because files you mounted are listed too, which could make the list non-empty before outputs arrive.